A recipe-planning app is adding two buttons to its admin screen for old Claude Managed Agents sessions: one to freeze a session and one to remove it. The designer has drawn an undo link beside both, assuming the first works like a folder that items can be moved out of.

The SDK's beta sessions interface has a call for each button:

```
client.beta.sessions.archive(sessionId)
client.beta.sessions.delete(sessionId)
```

Archiving makes the session read-only, and there is no unarchive. Deleting removes the session permanently. Neither action can be reversed, so both undo links have to go.

The freeze button maps to `archive`, for a session that should stay readable and take no further work. The remove button maps to `delete`, for one that should be gone. Since both are one-way, a confirmation dialog that states the outcome fits the screen better than an undo link.